Update Deployment (`POST /v1/deployments/{deployment_id}`), the beta Claude API endpoint for editing a Claude Managed Agents deployment, treats clearing differently from field to field. Four fields can be changed or omitted but cannot be cleared: `agent`, `environment_id`, `initial_events` and `name`. The `async_tools` field cannot be null. Five fields can be cleared: `budget`, `description`, `resources`, `schedule` and `vault_ids`. All five accept null for that purpose, while `description` also takes an empty string, and `resources` and `vault_ids` also take an empty array.